A designer, Olu, hands his developer a mockup of a lecture screen in which some measurements are pixels and others are percentages. He asks whether both can be used, whether faces will get stretched, and how to keep the lecturer in front of a backdrop.

In the Zoom Apps SDK, `drawParticipant` positions a participant's video in immersive mode, the Layers API's custom meeting layout. According to the Zoom plugin's guide in Anthropic's `knowledge-work-plugins` repository, `x`, `y`, `width` and `height` are each a PixelValue, written as `"Npx"`, `"N%"` or a plain number, so both kinds of measurement work. The aspect ratio is maintained for width and height. Stacking comes from `zIndex`, where higher values sit on top.

```javascript
await zoomSdk.drawParticipant({
  participantUUID: 'uuid-string',
  x: 0,
  y: 0,
  width: 640,
  height: 480,
  zIndex: 1
});
```

With the backdrop at `zIndex: 0`, the lecturer appears in front of it.